Hookify is a plugin in Anthropic's GitHub repository anthropics/claude-plugins-official. It makes it easy to create custom hooks, which are checks that run automatically while Claude works, in order to prevent unwanted behaviors. A hookify user does not edit `hooks.json` files. The user writes simple markdown configuration files, and each one defines a pattern for the plugin to watch for.